**Finding the Artifacts owned under a parent organization**

To see which Artifacts belong to the organizations beneath a parent organization, a caller of the Claude Compliance API makes one GET request with no path parameters. Ownership defines the scope: the list is made up of Artifacts owned by organizations under the parent organization. This operation is named List Code Artifacts and lives at:

```
GET /v1/compliance/apps/code/artifacts
```